**Handoff note: Claude API cost analysis for the ticket-triage service**

**State of the data.** I asked the owners whether they record `response.usage` (the per-response token accounting) on each request, since a representative day of it costs no API calls and fixes the unit in which we can quote savings ceilings, the most each change could save. They record nothing of the kind. They also have not shared a bill total or the usage and cost reports, so we hold only the code and a daily request count.

**What I did about the gap.** The analysis went ahead on the estimate from the request-building code. I added "log `response.usage` per request" to the proposed changes as a free-win diff, meaning it does not lower output quality.

**Prompt cache hit rate so far.** With volume as the only traffic data, I modeled requests as Poisson arrivals and used `1 - e^(-lambda·TTL)`, where lambda is requests per second and TTL is the lifetime of a cache entry. Treat the result as an approximation from an aggregate.

**Open item: is a longer TTL worth it?** The owners think their gateway keeps request timestamps. If those turn up:

1. Sort them and count a hit for each gap to the previous request that is <= TTL.
2. Repeat for every cache TTL that their platform offers.
3. Subtract. The difference between durations is the longer-TTL lever's ceiling on their real traffic.

**Open item: the first day of logs.** Once logging ships, request a representative day. It makes cache hit rate, the input/output split and thinking spend measurable, and it moves our ceilings from relative buckets to a percentage of the bill.